**Design review: a gated custom tool on the worker's host**

*Proposal under review.* A team runs Claude Managed Agents (beta) with a self-hosted sandbox, meaning tools execute on infrastructure the team operates through its own worker process. The agent has the `bash` tool. The team wants to add a custom tool that deploys builds, give it the `always_ask` permission policy, and serve it from the worker's host with its deployment credential in a local file.

*Comment 1: the policy covers less than the proposal assumes.* A permission policy settles one question, which is whether the model's call to a tool runs. It places no barrier between other code on the host and the tool's code or credentials. A `bash` command that the agent runs counts as such code, and it could read the credential file without ever calling the deploy tool.

*Comment 2: move the tool.* Any custom tool that needs `always_ask` should be served from a process the sandbox can't reach. Switching to `auto` would not change this advice, which covers both policies.

*Comment 3: the platform won't fill the gap.* Anthropic's security boundary ends at the sandbox. Keeping one tool execution away from another inside it is wholly the team's work.

*Comment 4: the planned cloud move.* If this deployment later uses Managed Agents through a cloud platform, whichever one it is, tool calls should run where they can reach neither the worker's cloud credentials nor the cloud metadata server.

*Verdict:* changes requested. Relocate the deploy tool and its credential, then resubmit.